A moving company's website estimates how many boxes a household needs. Customers tick rooms from a checklist, and Claude's answer appears as a number. Last month the developer also opened an API so that partner brokers could request estimates, and it forwards whatever text arrives.

That second entrance matters if the company wants its Claude offering to count as non-promptable, meaning the product itself enforces limits on what end customers can send, what they can see, or both. Anthropic's guardrail for this case is to check for workarounds: hunt for any other way of reaching Claude that skips the limit. A web app with a limit and an API without one is the standard example, and such an offering might still be promptable. The developer should list each route to Claude, including the broker API, and confirm that the checklist restriction holds on all of them.